# Decision record: tracking twelve custodians' chats by update time

**Context.** A Claude Enterprise organization has a legal hold on twelve named custodians and wants both a first export of their claude.ai chats and a way to keep it current, using the Compliance API List chats endpoint (`GET /v1/compliance/apps/chats`).

**Option 1: repeat a user-filtered query.** This form takes 1–10 `user_ids[]` values, obtained from List organization users, so twelve people need two queries. It pages with both `after_id` and `before_id`, and it is the only form that accepts `project_ids[]`. It sorts solely by `created_at`.

**Option 2: walk the whole organization.** Leaving off `user_ids[]`, which is the default, includes every chat the key covers. This form sorts by `created_at` or `updated_at` and pages forward only.

**Decision.** Option 1 produces the creation-ordered export, with parameters such as `user_ids[]=user_01WxYzAbCdEfGhJkMnPqRsTu` and `created_at.gte=2025-06-01T00:00:00Z`. Option 2 with `order_by=updated_at` keeps it current, and the custodians' chats are selected from its results. That walk is the recommended export pattern and needs no user enumeration: save the final page's `last_id`, then send it as `after_id` on the following run.

**Consequences.**

- Each run yields brand-new chats along with older ones that gained a message, entered or left a project, or were deleted in claude.ai.
- Stored chat names can go stale, because a rename or other edit is not guaranteed to bring a chat back ahead of the cursor.
- Writes are keyed by chat `id` and idempotent, so a reappearing chat does not create a duplicate.
- A populated `deleted_at` marks the record as deleted rather than updated, since that chat has no content left to fetch.